**`ANTHROPIC_BEDROCK_REGION_PREFIX` in Claude Code**

`ANTHROPIC_BEDROCK_REGION_PREFIX` sets the cross-region inference profile prefix that Claude Code tries first on Amazon Bedrock, instead of the prefix derived from the AWS region. The accepted values are `us`, `eu`, `apac`, `jp`, `au`, and `global`. The variable is ignored in AWS GovCloud regions, and it requires Claude Code v2.1.224 or later.

```bash
export ANTHROPIC_BEDROCK_REGION_PREFIX="global"
claude
```